**Our organization got results from a hosted Claude feature, yet I can't find a transcript or a hook request for it. Misconfiguration?**

Probably not. Some features that Anthropic runs for a Claude Enterprise organization make model calls of their own. Those calls aren't governed requests, the term for the inference requests behind a user's conversation or session, so Inference hooks don't send them to your AI security server. Your organization sees the results of the calls but not their transcripts.

Features in this group include Claude Approvals (beta), Claude Security scans (beta), Code Review (research preview) and smart reports. Related user activity can still be governed, for example what someone types or uploads when creating a smart report.